Priya maintains a skill that helps an agent fill out invoices. She wrote two versions and ran them head to head, and a judge that couldn't see which version was which picked one of them. She has a verdict now, but she still doesn't know what the better version did right.

The skill-creator plugin has an agent for that question, the Post-hoc Analyzer. Its definition lives at `plugins/skill-creator/skills/skill-creator/agents/analyzer.md` in the anthropics/claude-plugins-official GitHub repository. Its stated job is to "Analyze blind comparison results to understand WHY the winner won and generate improvement suggestions." A blind comparison is one in which a comparator picks side A or side B. The analyzer then explains that choice and proposes changes, so Priya gets reasons and suggested edits along with the result.